**Catching a dropdown in the wrong place**

A React autocomplete component can seem to work fine at first glance and still draw its list in the wrong spot. In a QA example from Claude Academy, pressing backspace after adding mentions made the autocomplete dropdown appear at the top of the page. Claude found the problem while running three tests, marking two as passed and this one as failed. It spotted the misplacement by interacting with the interface and taking screenshots through its computer use feature.